**Our UI shows a "working" spinner when a session leaves `idle`. Since we began sending the first message at creation, the spinner never appears. Why?**

Those sessions are never in `idle` before work begins. In Claude Managed Agents, a create call with a non-empty `initial_events` array starts the agent loop in that same call, and the session is created directly in `running`. The `idle -> running` transition your UI treats as the start signal doesn't happen, so it waits forever. Read `status` from the create response instead. In Python:

```python
session = client.beta.sessions.create(
    agent=AGENT_ID,
    environment_id=ENVIRONMENT_ID,
    initial_events=[
        {"type": "user.message", "content": [{"type": "text", "text": "Review the auth module."}]},
    ],
)
show_spinner = session.status == "running"
```